**Q: New here. A coworker said I can ask Claude about things across the whole organization, like team docs and Slack channels. Where is that?**

Check Claude's sidebar for a project called "Ask [Your Company Name]", with your company's name filled in. It is a separate project that an admin sets up and connects to company-wide sources, so it depends on your admin having created it. Working inside it, Claude searches across the connected tools in one place: team documents in SharePoint, company-wide Slack channels, other people's shared files, and company knowledge bases. Results follow your own permissions in each tool, except for a custom connector set up with a shared credential.